# Questions and answers: why the openshell-policy demo refuses to proceed

These answers concern `openshell-policy/`, a self-hosted sandbox demo in anthropics/claude-quickstarts. Its dispatcher gives each Managed Agents session a policy profile, proved inside a signed boundary called the ceiling.

**Why is the ceiling reported as `not signed` or changed?**
The `policy/` directory changed after `make keys`, which copies the demo ceiling to `state/demo/` and signs it with a local key. Edits to `policy/` or `agentpolicy.yaml` also make that copy stale, so `make check`, the step that proves `hello` inside the ceiling, fails. Run `make keys` again. In production, the policy owner re-signs.

**Why not create resources with `ant apply .`?**
It would mistake the skill files under `sandbox/` for skill resources. `make apply ANT_FLAGS=--yes` names `agents` and `environments` instead and maps the worker environment to `hello`. The user then mints the environment key in the Console and places it in `openshell-policy/.env`. The CLAUDE.md runbook instructs Claude never to echo that key.

**Why is my own environment refused with `no profile for environment env_...; refusing`?**
It is absent from the operator's map, and session or agent metadata cannot choose a profile, by design. Add `ANTHROPIC_ENVIRONMENT_ID=env_...` to `.env` and map it:

```
.venv/bin/agentpolicy environment set env_... hello
```

**Why is my agent refused in a mapped environment?**
It may have web tools, MCP servers or sub-agents, routes outside the sandbox that the ceiling does not govern. Turn them off, or set `profiles.<name>.outside_routes: true` if the user accepts that. Alternatively, `profiles.<name>.agents` is set and omits the agent's id; add it, or send the agent's sessions to another environment.

**Why does `agentpolicy` exit 2 with `no config at ...`?**
It will not run on defaults, which would use a ledger no dispatcher reads. Run it from `openshell-policy/` or set `AGENTPOLICY_CONFIG`; the make targets set it to `state/demo/agentpolicy.yaml`.